UI Toolkit features in the Zoom Video SDK do not all come without extra purchase: according to the Video SDK licensing reference in the Zoom Plugin for Claude, some of them require paid add-ons. The reference names recording, phone and captions as examples and follows them with "etc.", so the list is not complete. It raises the point as one of the questions to ask when a Video SDK feature does not work on an account.